# Questions and answers: Claude for M365 on Vertex AI with several teams

**Does each team need its own manifest for the Claude Office add-ins?**
No. Manifest parameters act as defaults that per-user values replace. When the add-in loads, a bootstrap endpoint (a service returning per-user settings) outranks Microsoft Entra ID extension attributes, which in turn outrank the manifest.

**Which Vertex AI keys can arrive from Entra ID by default?**
Anthropic's Microsoft Entra application, the default sign-in, passes `gcp_project_id`, `gcp_region`, `google_client_id` and `google_client_secret` for Vertex AI direct. The rest of its eight keys are `aws_role_arn` and `aws_region` for Bedrock direct, and `gateway_url` and `gateway_token` for an LLM gateway.

**Should all four Vertex AI keys go into attributes, then?**
Not `google_client_secret`. It is a credential, as is `gateway_token`, and both should be kept out of extension attributes even though the application can pass them. A bootstrap endpoint can return the secret instead.

**The bootstrap endpoint has top precedence. Does returning a new `google_client_secret` switch connected users over?**
It does not, because a bootstrap endpoint leaves a Vertex AI connection as it is. Users pick up the new secret by logging out and signing in again, so the old secret has to remain enabled until they have been asked to do that. Disable it afterward.

**What should users hear beforehand?**
Tell them before they log out that doing so erases their saved Claude for Outlook conversations and writing style.

**What happens to someone who ignores the request?**
Once the old secret is disabled and Google rejects it, the add-in logs out whoever still holds it.